Files, donor records and what colleagues carry in their heads are where a nonprofit's important work lives, and Claude can't see any of these yet. That, in Anthropic's account, is why most nonprofit staff on Claude follow one routine: pasting something into a chat, receiving an answer that is decent but generic, and returning to manual work. This diagnosis opens the description of the webinar "Claude for Nonprofits: A Staff Guide to Making Claude Useful on Day One".